`zoom-docs-mcp` is the dedicated MCP server for working with Zoom Docs, according to the zoom-mcp skill in the Zoom plugin for Claude. That plugin is partner-built, lives in Anthropic's knowledge-work-plugins GitHub repository, and helps with planning, building and debugging Zoom integrations. The skill's "Create a Zoom Doc" example assigns two jobs to `zoom-docs-mcp`: creating Zoom Docs and retrieving them.